When the Claude apps gateway gets past `config.load` and then exits with an OpenID Connect discovery error, there are two causes to rule out. The first is reachability: the pod running the gateway needs a path to the identity provider's issuer, which must serve `/.well-known/openid-configuration`. The second is trust in the TLS chain, which an organization with private PKI handles by setting `oidc.ca_cert_pem`. The issuer to test in both cases is the value of `oidc.issuer`.